**Review of a proposed Stripe setup for Claude Tag**

An admin drafted this plan for the Claude Tag Stripe connector and asked a colleague to review it:

> 1. Copy our Stripe account's full secret key, since the form asks for "Claude's secret key".
> 2. Connect it directly, skipping test mode.
> 3. Save the connector, then decide which channels should have it. It is our first Stripe credential on the **Claude's connectors** tab.

**Comment on step 1: change required.** The credential should be a Stripe restricted key with read-only resource permissions. The account's full secret key is the wrong choice. The wording on the form does not force it on you: "Claude's secret key" is just what the field is called, and it places no limit on the type of key. A restricted key is accepted there.

**Comment on step 2: suggestion.** Consider connecting Stripe test mode first. This is a recommendation to weigh, so it does not block approval.

**Comment on step 3: change required.** The order is backwards. Because this is the first credential for the service added from **Claude's connectors**, saving it switches it on across every workspace and channel at once. If only some channels should have Stripe, check where a new connector applies before you save.

**Revised plan.** Create a read-only restricted key, consider starting in test mode, work out the connector's reach, paste the restricted key into **Claude's secret key**, and save last.